`OTEL_LOG_RAW_API_BODIES`, `ENABLE_BETA_TRACING_DETAILED`, and `BETA_TRACING_ENDPOINT` are Claude Code environment variables that export session content; the last two form the detailed beta tracing pair. The `env` key in project settings (`.claude/settings.json`) and local settings (`.claude/settings.local.json`) can't set any of the three. Claude Code drops them and logs a warning shown by `claude --debug`. They belong in the shell, user settings, or managed settings. Versions before v2.1.251 allowed project and local files to set them.